A marketing writer leans on Claude heavily before a product launch and wants to see her limits for the current session and the week, without messaging IT to ask. Her company runs Claude Desktop as a third-party (3P) deployment, and she signs in to its gateway inside the app.

Claude Desktop v4.23118.0 (2026-11-05) added a "Your usage limits" card to Settings > Usage that shows session and weekly usage limits. It works where she signs in to a gateway in the app and that gateway reports the limits. If her gateway doesn't report them, the condition for the card isn't met. Spend limits are a separate thing, and they do not show on this card.